A custom reasoning level, written `.custom("xhigh")` or `.custom("max")`, raises Claude's effort for a single request in Claude for Foundation Models, the beta Swift package. The string names a Claude effort level and maps to it directly. It is needed because the named reasoning levels in Apple's Foundation Models framework go no further than high. The chosen model has to accept the level. If a request carries no effort at all, the Claude API applies the model's own default, and that default varies between models.